A hobbyist developer builds against one of several early Model Context Protocol (MCP) add-ons kept together in `experimental-ext-tool-annotations`. He hears that its authors want to advance it and wonders whether the whole repository will be renamed or moved.

SEP-3392 (Extension Lifecycle, a Final MCP process proposal created 2026-09-25) classified four repositories as Experimental, the earliest stage, and left them unchanged: `experimental-ext-interceptors`, `experimental-ext-variants`, `experimental-ext-triggers-events` and `experimental-ext-tool-annotations`.

When a repository of this kind hosts several extensions and one of them requests Beta, only that extension moves, into an `ext-<area>` repository. The others stay where they are. He should therefore expect a new location for the one extension that advances, while its identifier stays fixed across the stage change. Both Experimental and Beta extensions may make breaking changes.